**`guardrail.id` and `guardrail.version` in the Claude apps gateway**

The keys `id` and `version` inside a Bedrock upstream's `guardrail` block select which Amazon Bedrock guardrail the Claude apps gateway applies. `id` accepts the guardrail ID or its full ARN. `version` accepts a published version number or `DRAFT`. A version number has to be quoted in `gateway.yaml`, since a bare `1` fails at boot. The block needs Claude Code v2.1.281 or later on the gateway server.

```yaml
upstreams:
  - provider: bedrock
    region: us-east-1
    auth: {}
    guardrail:
      id: gr-abc123
      version: "1"
```